**Is Claude API usage data only available per day?**

*I thought these organization reports were daily only. I need to look at a spike that lasted a few minutes.*

Daily-only applies to the cost endpoint, `/v1/organizations/cost_report`. The usage endpoint of the same legacy Usage and Cost API, `/v1/organizations/usage_report/messages`, is finer. It aggregates usage into time buckets, which are fixed intervals chosen with the `bucket_width` query parameter. Three widths exist: `1m` fits minute-level analysis, `1h` reveals daily patterns, and `1d` serves weekly or monthly reports. For your short spike, send `bucket_width=1m` with `starting_at` and `ending_at` set around the incident. The Usage and Cost API is supported for Claude Console organizations and requires Admin API credentials.